One million tokens is the amount of material Claude Code can hold in view at one time, according to Anthropic's April 15, 2026 guide on session management. Several things count toward that figure: each file that has been read, each tool call and the output it returned, the conversation up to the present turn, and the system prompt. The name for everything visible to the model at once as it produces its next response is the context window.